A webhook processor can go down while Zoom events are still arriving. For that case, the Zoom plugin in the anthropics/knowledge-work-plugins repository gives two measures in its High-Volume Meeting Platform use case. Acceptance of each webhook waits until the queue write has happened. Messages that ended up in the dead-letter queue, which holds items that failed processing, are run again through the recovery component named DLQ Replay.